**Designing for the photocopier in the k12-lesson-plan-creation skill**

Anthropic's k12-lesson-plan-creation skill, published in the GitHub repository anthropics/k12-teacher-skills, includes a rendering guide named `claude-artifact.md`. It covers Design pages, which are US-Letter pages on a Design canvas that a teacher edits in Claude and exports as a PDF. The guide assumes that these pages will be printed in black and white and often photocopied.

Color is allowed on a page, but nothing may depend on it. Every page has a plain white background (#ffffff) and keeps a print margin. Titles and table headers use dark text, never white text on a filled bar, because such a bar photocopies as a black block.

Type size has a floor: body text is at least 12 point. A label on a writing space is set at the same size as the question it answers.

An answer space is simply white space beneath its prompt. Nothing is drawn around it, so it has no border however faint, no rounded corners and no fill. Its size follows the grade. A 2nd grader's answer needs close to three inches, and a 10th grader's needs at least an inch and a half.

Drawings have an edge rule. Whatever touches the edge of a drawing's box is cut off, so a number line or other drawing keeps its end labels and marks inside its own box with room to spare. Cut-outs are drawn at true size. The guide also tells Claude to put nothing on a page that only works on a screen.